Faisal Fernando manages tooling for a university research lab. Before a planning meeting he wants to know whether the lab's literature-review agent can get a second opinion from another model, and if so, from which model.

The Anthropic Terraform provider, in public beta, exposes this for Claude Managed Agents through the `anthropic_beta_agents` data source. The attribute `items.multiagent.multiagent_20261001.advisor` says whether the session's primary thread can consult an advisor model. It has `disabled` and `enabled` nested attributes. The `enabled` block has one read-only attribute, `model`, a String holding the advisor model id:

```text
items.multiagent.multiagent_20261001.advisor.enabled.model   (String)
```

Faisal finds the agent in `items` by its `name` or `id` and follows that path to the model id. The parent `multiagent` attribute is null when the agent is single-threaded, so he checks it first.